**Q: We already have a "Champion" tag in Common Room, and I'd hate to end up with duplicates. How does the call-prep skill handle tags, and does it write anything at the account level?**

The Common Room plugin's call-prep skill reuses tags that already exist. For role tags such as "Champion", it first looks up existing tags with `commonroom_list_objects` (objectType Tag). A missing tag is created with `commonroom_create_object` (objectType Tag, entityType contact), and tags are applied with `commonroom_update_object`. At the account level, the skill proposes one note on the organization, containing a summary, objections, and next steps with owners and dates. The note and the tags are proposed alongside the per-attendee activities and are written only after the seller approves.